Three engineers on a robotics team each run a different Linux distribution: Kwame is on Ubuntu, Sofia on Fedora, and Jun on Arch Linux. Kwame writes the onboarding notes and needs one install line per machine so everyone gets C++ diagnostics in Claude Code.

The clangd-lsp plugin for Claude Code supplies clangd, a C/C++ language server, and its README lists a package-manager command for each distribution. The package name differs every time:

```bash
# Ubuntu/Debian
sudo apt install clangd

# Fedora
sudo dnf install clang-tools-extra

# Arch Linux
sudo pacman -S clang
```

Kwame's own Ubuntu machine, like any Debian system, takes the package `clangd` through `apt`. Sofia installs `clang-tools-extra` with `dnf`, and Jun installs `clang` with `pacman -S`. All three commands run with `sudo`.